**I've been avoiding `low` effort because I figure it makes a new model worse than the old one I already trust. Is that fair?**

Not in at least one measured case. Effort is the setting that trades cost for intelligence on a request. On Anthropic's 478-problem SWE-bench Pro coding subset, Claude Opus 5 at `low` effort beat Claude Opus 4.8 at its default, for about 30% of Opus 4.8's cost per solved task, priced as a customer is billed. Each side of that comparison is one run from August 2026, and it covers this benchmark only. When you evaluate an upgrade from Opus 4.8, include Opus 5 at `low` alongside Opus 5 at its default.